"AI's impact and your discipline" is followed, in Claude Academy's teaching AI Fluency course, by a lesson that turns from analysis to application. In that next lesson, educators apply their disciplinary knowledge to make the AI Fluency Framework specific to their field. They work with colleagues to develop discipline-specific applications of the framework's 4Ds.